# Recipe: One Application Span and One Conversation ID per Chat Turn (Anthropic TypeScript SDK)

A chat backend often needs two things from OpenTelemetry tracing: a span of its own around each turn, and a label showing which conversation a Claude call belongs to. The Anthropic TypeScript SDK supports both in a single function. The recipe assumes that a tracer provider, context manager and propagator were registered at startup.

```typescript
import Anthropic from "@anthropic-ai/sdk";
import { trace } from "@opentelemetry/api";

const client = new Anthropic();
const tracer = trace.getTracer("my-service");

async function answerTurn(text: string) {
  await tracer.startActiveSpan("answer_turn", async (span) => {
    try {
      await client.messages.create(
        { model: "claude-opus-5-6", max_tokens: 1024, messages: [{ role: "user", content: text }] },
        { openTelemetry: { conversationId: "conv_42" } },
      );
    } finally {
      span.end();
    }
  });
}
```

**The parent span.** `trace.getTracer("my-service")` returns a tracer, and `startActiveSpan` runs the async callback with the new span active. The SDK call is awaited inside that callback, and the `finally` block ends the span. Other SDK methods fit the same wrapper, including the beta `client.beta.sessions.events.send(session.id, { events: [...] })` with a `user.message` event.

**The conversation ID.** `messages.create` takes the request body first and request options second. The `conversationId` goes in the second object, under `openTelemetry`, and applies to that call only. A real handler would pass its own ID in place of `"conv_42"`.

**What stays on the client.** Settings for the client as a whole, namely `tracerProvider`, `traces` or the value `false`, go in the `openTelemetry` option of `new Anthropic({...})` instead.